A help-desk technician right-clicks inside the Claude panel in PowerPoint on a Mac, hoping for an option to look at the page's code, and the menu offers nothing of the kind.

That option depends on a setting called Office developer extras, which the debug command of Anthropic's claude-for-msft-365-install plugin lists as the first of three gates for inspecting the Claude Office add-in on macOS. The order matters: he has to quit the Office app first, and only then run one command per app.

```bash
defaults write com.microsoft.Excel OfficeWebAddinDeveloperExtras -bool true
defaults write com.microsoft.Powerpoint OfficeWebAddinDeveloperExtras -bool true
defaults write com.microsoft.Word OfficeWebAddinDeveloperExtras -bool true
```

Setting this makes right-click → **Inspect Element** appear inside the task pane, the panel in which the add-in runs. The other two gates are Safari's Develop menu and, on Sonoma and later, the macOS Developer Tools allowlist.